**Path params for retrieving a Message Batch on the Claude API?**

There is exactly one: `message_batch_id`. It is a string holding the ID of the Message Batch you want, and it fills the final segment of the Retrieve a Message Batch path, `GET /v1/messages/batches/{message_batch_id}`.

A batch ID looks like `msgbatch_013Zva2CMHLNnXjNJJKqJ2EF`. With that value substituted, the path becomes:

```
/v1/messages/batches/msgbatch_013Zva2CMHLNnXjNJJKqJ2EF
```

In a shell script you might keep the ID in a variable and build the URL as `https://api.anthropic.com/v1/messages/batches/$MESSAGE_BATCH_ID`. The batch's ID also shows up as the `id` field of the `MessageBatch` object in the response.